Usage is something to account for when scanning a repository for vulnerabilities in Claude Code, because every scan counts toward it. Anthropic stated this on Jul 22, 2026, when it announced the beta plugin that performs the scans, verifies findings and drafts patches. That plugin is Claude Security, and the rule applies to each scan that it runs.